The cold-start-interview skill in the privacy-legal plugin of Anthropic's claude-for-legal repository tells Claude to propose first tasks once setup is done. One is diffing the privacy policy against the company's actual data collection, since the two sometimes drift. Another is taking on a customer data processing agreement (DPA) that is waiting in the queue. A third applies only if data subject access request (DSAR) volume is high: building a DSAR response template from the team's systems list.